More resources for innovation are what teams can gain when modernizing code cuts their operational expenses. Anthropic traces those savings to cheaper maintenance and to less reliance on specialized expertise. Among the four returns it lists, the others being speed and scale, risk reduction and knowledge preservation, Anthropic's Code Modernization Playbook introduces possible financial gains with the words "Most significantly."